**Quick check: pseudonymized data is still personal data, as far as the claude-for-legal triage skill is concerned?**

Correct, under GDPR. The use-case-triage skill in the privacy-legal plugin of Anthropic's claude-for-legal repository puts it in one sentence: "Pseudonymized data is still personal data under GDPR." The statement appears in the skill's handling of the "it's anonymized" claim, which does not automatically lead to PROCEED, the result that lets a processing activity move ahead without an assessment. For that reason the skill has Claude ask how the anonymization was done and whether people could realistically be re-identified from the data set. As with every output of the plugin, the triage result is a draft for attorney review.